**Q: What does the month-end-prep skill in Anthropic's small-business plugin actually do?**

It covers the bookkeeping side of closing a month. The skill lives in the GitHub repository anthropics/knowledge-work-plugins, and it reconciles an accounting ledger (MYOB, NetSuite, QuickBooks, Xero or Zoho Books) against settlements from PayPal, Shopify, Square and Stripe. Along the way it flags transactions that need attention, suspicious duplicates and missing receipts. After the reconciliation, it writes a plain-English narrative of the profit and loss (P&L) report and exports a close packet made of two files: an xlsx file and a one-page PDF. The plugin's README cautions that it does not provide financial or tax advice and that you, and where appropriate a qualified professional, should review outputs before use.